Browsing the company's bucket, a developer at a surf-forecast app finds a folder called `slab-manifest/` and guesses that it has the same visitors as `slab/`. The bucket is a customer-held Amazon S3 bucket for Claude's Enterprise Frontier Safeguards (EFS).

The guess is wrong in one respect: the ingest role writes to `slab/` but has no grant on the manifest folder. Of the ingest, read, maintenance, media-erasure and verify roles in the EFS CloudFormation template, two can touch `slab-manifest/` and `safeguards-data/slab-manifest/`.

The read role gets objects and versions there (`s3:GetObject`, `s3:GetObjectVersion`) and lists both (`s3:ListBucket`, `s3:ListBucketVersions`). The maintenance role reads, writes with `s3:PutObject`, soft-deletes with `s3:DeleteObject` and lists with `s3:ListBucket`. Among these five roles, any write or delete in the manifest folders therefore comes from `anthropic-efs-${RoleDigest}-maintenance`.